Gathering competitive research across multiple sites, looking up information on the web or scraping a URL can each begin with an ordinary request to Claude in Claude Code, without typing a slash command. Those conversational requests draw on the tools of the Firecrawl plugin, which offers this route alongside commands like `/firecrawl:search` and `/firecrawl:agent`.